While writing a container build, Kwame wants Claude Code plugins baked into the image under `/opt`, but each install lands in `~/.claude/plugins`. What he is building is a plugin seed, a pre-populated plugins directory that Claude Code can load without cloning. Setting `CLAUDE_CODE_PLUGIN_CACHE_DIR` to the seed path at build time redirects the installs:

```bash
CLAUDE_CODE_PLUGIN_CACHE_DIR=/opt/claude-seed claude plugin marketplace add your-org/your-marketplace
CLAUDE_CODE_PLUGIN_CACHE_DIR=/opt/claude-seed claude plugin install code-formatter@your-marketplace
```

The first command adds the marketplace, which is the plugin catalog, and the second installs a plugin from it. The result mirrors the layout of `~/.claude/plugins`: `known_marketplaces.json`, `marketplaces/<name>/`, and `cache/<marketplace>/<plugin>/<version>/`. The build path isn't permanent, so Kwame may mount the seed at a different path later. At runtime, `CLAUDE_CODE_PLUGIN_SEED_DIR` points Claude Code to it.